AWS Startups Solution Architecture is a plugin listed in the Claude marketplace, where it can be added to Claude. It comes from the AWS Startups Solution Architecture team, whose name it shares. According to its listing, the plugin offers "Technical AWS solutions for the problems startups get stuck on," and it delivers that material as a set of included skills for work on Amazon Web Services (AWS).